# The `claude_code.api_error` event in Claude Code telemetry

Claude Code can export events through OpenTelemetry (OTel), and one of them records failed calls to the model. Whenever an API request to Claude fails, Claude Code logs `claude_code.api_error`, whose `event.name` attribute is `"api_error"`.

The event begins with the standard attributes, an ISO 8601 `event.timestamp`, and `event.sequence`, a per-process counter for putting events in order. It then describes the request: `model` (for example, "claude-sonnet-5"), `error` with the error message, `duration_ms` with the request duration in milliseconds, `request_id`, `speed`, `query_source` and `effort`.

Several attributes are conditional, and their absence carries meaning. `status_code` holds the HTTP status code as a number, so a failure that isn't an HTTP error, such as a connection failure, has no `status_code` at all. `effort` reports the effort level applied to the request and is left off when Claude Code sent none, as happens with a model that doesn't support effort.

Two identifiers help trace a failure. `request_id` is the API's own ID and looks like `"req_011..."`. A timeout or a connection error may end the request before the server produces one. For those cases there is `client_request_id`, a UUID that the client generates and sends in the `x-client-request-id` request header. It is available even when no server `request_id` ever existed.

Finally, `attempt` counts how many attempts were made, and the initial request is included in that count. A value of `3` therefore covers three tries in total rather than three retries on top of the first.